Marco administers his company's Anthropic organization. He writes a small script to edit the description on a bot identity, authenticates it with his Admin API key, and cannot get the change to go through.

The credential is the problem. The Claude API's Update Service Account endpoint, `POST /v1/organizations/service_accounts/{service_account_id}`, does not accept Admin API keys. It requires an OAuth access token with the `org:admin` scope, and there are two ways to obtain one. Marco can log in from the command line:

```bash
ant auth login --scope org:admin
```

Alternatively, the token can come from a workload identity federation (WIF) rule. Either way, the token goes in the `Authorization: Bearer` header. One exception applies: setting `organization_role` to `admin` may need an interactive credential, meaning a user OAuth token or a Console session.